**`handleItem()` on the self-hosted worker (Anthropic TypeScript SDK)**

`handleItem()` is a method of the beta self-hosted worker that serves a single managed-agents work item you have already claimed. A typical case is an `ant beta:worker poll --on-work` script that handed the item to a fresh process. Called with no arguments, the method reads four environment variables: `ANTHROPIC_WORK_ID`, `ANTHROPIC_ENVIRONMENT_ID`, `ANTHROPIC_SESSION_ID` and `ANTHROPIC_ENVIRONMENT_KEY`.

```ts
await client.beta.environments.work.worker({ workdir: '/workspace', tools }).handleItem();
```